Will an app's stored `sub` values or refresh tokens be disturbed by moving from ES256 to RS256 in the Sign in with Claude beta? No: `sub` remains the same and no refresh token is revoked. What does change is how Anthropic signs ID tokens, both on sign-ins and on refreshes, once the app's **ID token signing algorithm** is switched in the Claude Console.